A Microsoft 365 administrator kept a handwritten list of the file classifications that his Claude organization blocks. One of them is no longer blocked, yet none of his teammates remembers removing it individually.

The Claude Compliance API tracks this with the activity type `org_purview_sensitivity_label_updated`, recorded when a Microsoft Purview sensitivity label is added to or removed from the organization's list of blocked labels.

```
GET /v1/compliance/activities?activity_types[]=org_purview_sensitivity_label_updated
```

The `action` field has three possible values. `"blocked"` means the label was added to the list. `"unblocked"` means it was removed, either on its own or as part of unlinking the tenant. The third value is `"unspecified"`. An `"unblocked"` entry therefore does not always mean that someone removed that single label, and he should ask whether the tenant was unlinked before blaming an individual edit.